A dependency-news agent summarizes project pages for an engineering newsletter. Its sandbox is already permitted to download libraries from the big code-hosting sites, so the developer expects the agent's page-reading tool to have those sites too.

The two are separate on Claude Managed Agents (beta). In a `limited` cloud environment, `allow_package_managers` opens the package manager hosts, `github.com` among them, to code in the sandbox. It adds no hosts for web search and web fetch. The same is true of `allow_mcp_servers`: enabling it adds nothing for the `web_search` and `web_fetch` tools.

To let the agent read a site with `web_fetch`, the developer lists that host in the environment's `allowed_hosts`, choosing only hosts the team operates or trusts. Each web tool should also have an `allowed_domains` allowlist: the sites the agent needs on `web_fetch`, and the sites you want results from on `web_search`.